**Choosing the HTTP method and URL for a memory operation**

Code that talks to a Claude Managed Agents memory store (beta) over plain HTTP needs only two URLs to add, read and edit memories. Adding and editing both use `POST`, so the presence of a memory ID in the URL is what tells them apart.

- Adding a memory: `POST /v1/memory_stores/{memory_store_id}/memories`
- Reading a memory's newest state with its whole content: `GET /v1/memory_stores/{memory_store_id}/memories/{memory_id}`
- Editing a memory that exists: `POST /v1/memory_stores/{memory_store_id}/memories/{memory_id}`